# Backlog tickets: hardening an orchestration mode prototype

**Starting point.** A prototype copied from Anthropic's Python orchestration mode example for the Claude API (`claude-opus-5-6`, `xhigh` effort). While the mode is on, the model sends subtasks to a tool called Workflow, which runs them as parallel subagents. The mode is toggled by mid-conversation system messages, so the target model and platform must support those.

**Ticket 1: Replace the journal store.**
*Today:* subagent runs are journaled in a local JSON file.
*Done when:* the journal lives in a store that survives a process restart and remains safe when several machines write to it concurrently.

**Ticket 2: Enforce a session budget.**
*Today:* `MAX_TOTAL_SUBTASKS` bounds one Workflow call at a time.
*Done when:* a running total covers all subagents launched in the session, and the harness declines any launch beyond a hard cap. The purpose is to stop a runaway plan from using up the quota.

**Ticket 3: Accept orchestration programs.**
*Today:* Workflow takes only a flat list of subtask strings.
*Done when:* the model can emit a short program containing branching, loops and reduce steps, and that program runs in an isolated interpreter.

**Ticket 4: Sandbox bash.**
*Today:* model-written commands execute directly on the host.
*Done when:* they are sandboxed. This is required before anything beyond local experimentation.

**Out of scope.** Four patterns move over as they are:

- the mode reminders (entry text, periodic one-line refresher, exit notice);
- standing consent in the Workflow tool description, which lets the model orchestrate substantive tasks without asking first;
- journaling as a technique, since Ticket 1 changes only the storage;
- the verification wave, in which a second set of subagents attempts to refute each result.

These tickets strengthen the execution substrate only.